**How to structure test cases for a Claude API prompt evaluation**

A request such as "Create a Python function to extract the AWS account ID from an ARN" becomes a test case once it is stored as a JSON object, and many such objects gathered in a JSON array form the full evaluation dataset. That is the layout Claude Academy's "Building with the Claude API" course uses. The description of the job for Claude sits in a property named `task`:

```json
[
  {
    "task": "Description of task"
  }
]
```